When a delegated task comes back mediocre, the wording of the prompt is almost never the reason; the usual gap is that Claude was not given enough rich context to work with. That claim comes from Austin Lau of Anthropic, who made it in June 2026 about Claude Cowork, the workspace in the Claude desktop app where users describe an outcome and come back to finished work.